A developer on the Claude API who wants thinking between tool calls can pick Claude Haiku 5.5, Claude Sonnet 4.6, 5, 5.5 or 5.6, or Claude Opus 4.6, 4.7, 4.8, 5, 5.5 or 5.6. Claude Fable 5, 5.1 and 5.2 also qualify, as do Claude Mythos Preview and Claude Mythos 5, 5.1 and 5.2. All of them work through Managed Agents and the Messages API. Two older models, Claude Haiku 4.5 and Claude Opus 4.5, are limited to a Messages API beta with deprecated extended thinking. The capability is called interleaved thinking.